**Separate paths for good and bad tool input in Python**

Once a streamed Claude tool block closes, Python code faces two outcomes: the accumulated text parses, or, since fine-grained tool streaming sends unvalidated fragments, it does not. Each outcome deserves its own branch. In this helper, `raw_input` is the string of concatenated `partial_json` fragments available at `content_block_stop`:

```python
import json

def on_block_stop(raw_input: str) -> None:
    try:
        parsed = json.loads(raw_input)
    except json.JSONDecodeError:
        print(f"Invalid tool input: {raw_input}")
    else:
        print(f"Tool input: {parsed}")
```

A failed `json.loads` leads to the branch that handles the raw string, while success reaches the branch that uses `parsed`. The construct is Python's `try`/`except`/`else`.